**Q: What is the extraction step of clinical-note-extract supposed to produce?**

A: In the clinical-note-extract skill, part of the healthcare plugin in Anthropic's anthropics/healthcare GitHub repository, Step 2 (Extract) aims to produce exactly one entry for each variable in the schema, which is the list of variables to pull from a clinical note. Every entry that carries a non-null value must be backed by a verbatim span, meaning text copied word for word from the note. A variable that the note does not answer still gets its entry, with a null value and a reason attached, so the output covers the whole schema rather than only the fields that were found.